**A teammate says Bedrock is Bedrock, so Claude Opus 5.6 progress updates work on either flavor. True?**

Not true. On Amazon Bedrock, as opposed to Amazon Bedrock (bedrock-runtime), the progress updates beta covers just five models: Claude Fable 5.1, Claude Mythos 5.1, Claude Fable 5, Claude Opus 5.5 and Claude Sonnet 5.5. Claude Opus 5.6 isn't among them, and neither are Claude Fable 5.2, Claude Mythos 5.2 or Claude Sonnet 5.6. Those four are supported on bedrock-runtime.

Progress updates are brief notes Claude writes between tool calls. To show them on the Messages API through Amazon Bedrock, choose one of the five models, set `thinking.display` to `"updates"`, and send the `thinking-display-updates-2026-08-18` beta.